**Decision guide: choosing a command in the Lovable plugin for Claude Code**

The Lovable plugin connects Claude Code to Lovable's AI-powered app builder through three main commands. The right one depends on whether the project exists yet and on whether the work concerns the app or its database.

**The app does not exist yet.** Use `/lovable:build`, the command for creating new apps.

**The project exists and needs to change.** Use `/lovable:iterate`, which sends change requests to an existing Lovable project. A typical request is "add dark mode to my project". The command shows unified diffs (removed and added lines displayed together) so that the changes can be reviewed, and it then leaves two paths open: continue refining, or publish.

**The task concerns data.** Use `/lovable:db`, which manages the project's Cloud Postgres database. It covers four jobs:

1. checking status
2. provisioning new databases
3. running SQL queries
4. retrieving connection info

A request such as "show me all users in my app's database" belongs with this command.

**The task fits none of the three.** The plugin gives access to the full Lovable MCP toolset, meaning the tools of the official Lovable MCP server that it bundles. Inspecting a project, looking through its edit history, viewing analytics and uploading files are all part of that toolset. So are external integrations with Linear, Notion and Slack.